Skeptic reviewers are the two agents that attack entries in the gap inventory, the per-site table of translation answers in Anthropic's Claude Code Migration Kit. Entries reach them in batches grouped by file or struct. The pair works in parallel and in separate contexts, neither sees the other's verdict, and each must cite the line that justifies its call. They run on the model given by `[reviewer model]`, per the Model plan; inheriting the session's default model is a deviation and has to be logged.